**Is there a setting, on the agent or the session, that lets me raise the caps on dynamic workflow runs in Claude Managed Agents? We'd happily allow more threads.**

No such setting exists. In Claude Managed Agents (beta), a dynamic workflow run is how an agent spreads work with many pieces across threads, and the server sets its limits. Your code can't configure them. That covers all four: threads working at once (64 today, a number the API doesn't promise), threads over a run's life (1,000, though a run's count might still pass it), run lifetime (24 hours by default) and runs open at once per session (10 by default, idle ones included). The agent itself can give a run a shorter lifetime, but your code can't set that value.